**Q: Quick one. Command to see which Claude Enterprise MCP tunnel release is on my cluster?**

If the install was made with `helm`, run:

```bash
helm list -n mcp-tunnel
```

Look at the chart version in the output. MCP tunnel stack releases in Claude Enterprise are named by chart version, so that number is your release. A chart version of `3.0.0`, for example, means release 3.0.0 from December 15, 2026.

The command applies to installs made with `helm`. A Docker Compose deployment is identified differently: you match the image digests in the `.env` file of its deployment directory against those of a release. Once you have the number, compare it with the supported range, which is Helm chart 3.0.0 and later.